**What examples in a Claude prompt are useful for**

Examples, meaning sample input/output pairs included in a prompt for Claude, are particularly useful for four jobs:

- Capturing corner cases or edge scenarios
- Defining complex output formats, such as specific JSON structures
- Showing the exact style or tone you want
- Demonstrating how to handle ambiguous inputs

A sarcastic tweet labeled "Negative" in a sentiment prompt illustrates the first job, since sarcasm is a corner case for that task.